**Q: I know exactly what the end result should be, but I can't spell out how to get there. What should I reach for in Claude Code?**

Set a goal. The `/goal` command is the right choice when you can describe "done" better than you can describe the steps. You state a completion condition, and Claude keeps working across turns until a fast evaluator confirms it has been met. For example:

```
/goal all tests in src/billing pass, and the type checker reports zero errors
```

That command names an outcome and lists no steps. Keep in mind that the evaluator only reads the transcript, so the outcome must be checkable from output Claude produces.